A two-person bookkeeping practice is deciding whether it can get AI help inside its spreadsheets. One partner, Devon, assumes that anything built into Excel must be reserved for large companies or still be an early preview, so he has not bothered to look. He already pays for a Claude Pro subscription.

His subscription covers it. Claude for Excel, the add-in that puts Claude inside Excel, is generally available to the Pro, Max, Team, and Enterprise plans. Devon qualifies on Pro, and the practice would also qualify if it later moved to Max or Team. To begin, he opens the "Claude for Microsoft 365" listing on Microsoft AppSource, selects "Get it now", activates the add-in in Excel, and signs in with his Claude account.